**Pointing Argo CD at the exact chart that was verified**

A news agency links Claude to its photo archive through a Claude Enterprise MCP tunnel that Argo CD deploys. The team has verified a new tunnel release and wants the Application to deploy that chart and no other.

The method depends on the Argo CD version, and either one is used only after the upgrade's checks pass:

* **Argo CD 3.1 or later:** Put the chart's digest in the Application's `targetRevision`.
* **Earlier versions:** Copy the verified chart to a registry that the team controls and that has immutable tags. Then set the chart's exact version in the Application.

If the agency runs a version older than 3.1, it needs such a registry ready for the upgrade. In both cases the team then starts a manual sync and watches the rollout with `kubectl -n mcp-tunnel rollout status deployment/mcp-tunnel`.